**`media_type` in the Zoom RTMS handshake**

`media_type` is a bitmask field in the Zoom RTMS handshake that selects which media an app receives. AUDIO has the value 1, VIDEO has 2, and DESKSHARE, meaning screen share, has 4. The troubleshooting guide in the Zoom Plugin for Claude also shows `9` for audio plus transcript, `5` for audio plus screen share, and `32` for all media.

```javascript
media_type: 1  // Just audio
media_type: 9  // Audio + Transcript
media_type: 5   // Audio + screen share
media_type: 32 // All media
```